Halfway through an afternoon of tuning prompts for a subtitle-translation service, an organization admin wants a quick look at one message that Anthropic flagged. She has no automation for it and only needs access from her own computer.

CLI sign-in fits. On Claude Platform, the beta Safety Cases API accepts an access token with the `flagged_messages:read` scope, and someone with the admin role in the Claude Console organization can get one with this command:

```bash
ant auth login --profile flagged-messages --scope flagged_messages:read
```

The command has a side effect that matters for her open work. It makes `flagged-messages` the active profile for every client on the machine, not only for the CLI. That profile's token does nothing except read flagged messages, so any other request that uses it fails. Her translation tests will break if they pick up this token while the profile is active.